The `fileSuggestion` command, which supplies `@` file path autocomplete in Claude Code in place of the built-in suggestion, runs under two conditions that a script author should know. First, Claude Code gives it the same environment variables as hooks, including `CLAUDE_PROJECT_DIR`. Second, Claude Code stops waiting for the command after five seconds, so the script has to print its file paths within that time.